A daily chart of connector calls that dips at its final point may reflect timing, not a drop in activity. For Cowork sessions that run in the cloud, in environments that Anthropic manages, the count of successful connector calls on the latest available day can be low until data for the following day comes in. In the Claude Enterprise Analytics API, the API for organization-wide Claude Enterprise engagement and adoption data, that count is the user activity field `connectors_used_count`.